# Invoking a Skill from a Plugin Slash Command

A Claude Code slash command is a Markdown file with optional YAML frontmatter, and its body is the prompt. When a plugin also ships a skill, meaning packaged specialized knowledge, a command can draw on it by naming it in that prompt text. The plugin-dev plugin in the anthropics/claude-plugins-official repository demonstrates this in the examples file `plugin-commands.md` of its command-development skill, under the title "Skill Integration".

The example file is `commands/document-api.md`. It begins this way:

```markdown
---
description: Document API following plugin standards
argument-hint: [api-file]
---

API source code: @$1

Generate API documentation following the plugin's API documentation standards.

Use the api-documentation-standards skill to ensure:
```

Here `$1` is the first positional argument and `@` is the file reference syntax, so `@$1` brings in the API source that the user names. The sentence beginning "Use the api-documentation-standards skill" is the invocation. Five requirements follow it: compliance with the OpenAPI 3.0 specification, formatting consistent with the plugin's documentation style, coverage of all endpoints and schemas, realistic usage examples, and documentation of every error scenario.

After the requirements, the command spells out what the skill supplies:

```markdown
The skill provides:
- Standard documentation templates
- API documentation best practices
- Common patterns for this codebase
- Quality validation criteria
```

The prompt closes with "Generate production-ready API documentation." Four key features are listed for the example: it invokes the plugin skill by name, it documents the skill's purpose, it sets clear expectations, and it leverages the skill's knowledge.